**prior-auth-review-skill: first steps in Claude.ai**

The Prior Auth Review sample skill reaches Claude.ai as a ZIP file for prior-auth-review-skill. Organization Owners on Team and Enterprise plans and individual Claude users start the same way. First they download the ZIP file. Next they review the sample skill thoroughly and make edits and adjustments, fitting it to the organization's workflows or to their own workflow. Uploading the skill comes after those two steps.